One eval hillclimb, the change-and-measure loop for improving a Claude-powered app, ended up unable to tell any of its edits apart from the default prompt. The tuned prompt generated the artifact being scored, and all comparisons had used just one baseline build. Rescoring a fixed build moved the train mean by roughly ±1.4, yet three builds from identical prompt text landed about 7 points apart. That larger number is the build spread, the variation contributed by the generation step itself.